**I'm setting up Anthropic's On-Call Kit and assumed `paging-log.md` is one file that keeps growing forever, with new entries at the bottom. Is that how it works?**

No on both counts. The paging log in anthropics/oncall-kit, where Claude records each page or no-page decision, is rotated monthly. At rotation the current file is moved to `paging-log/{{YYYY-MM}}.md`, with the placeholder standing for the year and month, and a fresh `paging-log.md` is started. Within the file, entries are appended newest first, as the comment at the end of the template says:

```
<!-- entries append below, newest first -->
```

The most recent decision is therefore the first entry below that comment, and earlier months are found in the `paging-log/` directory.